A window of 8-12 quarters is shared by four of the charts that an earnings update must contain. Bars are used for two of them: revenue, with the current quarter highlighted, and EPS on both an adjusted and a GAAP basis, each marked with beats and misses against estimates. Lines are used for the other two: one tracks gross, EBIT and net margin, and a multi-line chart tracks relevant operating metrics like customer count, ARPU or units sold. The list comes from Step 12 of the earnings-analysis skill in the earnings-reviewer plugin of Anthropic's financial-services repository.